# Questions about re-running workflows in the TypeScript Agent SDK

The `Workflow` tool, available from Agent SDK v0.3.149, runs a script that orchestrates many subagents in the background. These answers concern running such a script a second time.

**Can an earlier run be resumed?**
Yes. The `resumeFromRunId` string takes the run ID of a prior `Workflow` invocation.

**Does all the work repeat?**
Not normally. An `agent()` call that completed and whose inputs haven't changed usually returns a cached result. Every other call runs live. Caching is the usual outcome and not a guarantee, since some completed calls can run again.

**Will a run ID from another session work?**
No. Resuming is limited to the same session.

**How can a call point at the script from a previous run?**
A previous run's returned `scriptPath` can be passed back in the `scriptPath` field. That field takes precedence over `script` and `name`. The session's tools must include `Read`, or Claude Code rejects the path with an error.

**Where does `name` look?**
It resolves to a built-in workflow or to one saved in `.claude/workflows/`.

**Why doesn't a new `title` change anything?**
The `title` and `description` input fields are ignored. The script's `meta` block supplies both, and an inline `script` has to start with that block as a literal:

```typescript
export const meta = { name: "audit", description: "Audit the source files" };
// The body follows, using agent(), parallel(), pipeline() and phase().
```

**Can the progress view show stages?**
An optional `phases` array inside `meta` groups agents under named stages there.